The `error` field in a Validate External Key response has the type string or null. This endpoint, part of the Claude API's beta organization API, runs an encrypt/decrypt roundtrip against the customer's configured KMS key. When the response's `status` is `failure`, `error` is a string containing the error message. In any other case, which means a `status` of `success`, the field is null.